**Q: What does the portfolio-status skill in Anthropic's claude-for-legal repo actually do?**

It gives an in-house litigation counsel a single rollup of the matters they own. The skill, invoked as `/portfolio-status`, belongs to the litigation-legal plugin in the `anthropics/claude-for-legal` GitHub repository. It reads the plugin's matter log and summarizes the portfolio along six lines: how matters are distributed by risk, which deadlines are coming up, which matters have gone stale without an update, totals by materiality category, how matters are spread across litigation stages, and a list of flagged anomalies such as overdue deadlines. The plugin as a whole is built for counsel who own many matters at once, most of them run by outside firms.